**A pairing conversation: editing credentials through the Claude Admin API in Python**

*Two developers are extending a tool built on `client.beta.organization`, the SDK accessor for the Claude Admin API (SDK releases from August 26, 2026 on).*

**Ines:** I want one screen with new, edit and retire buttons for API keys, service accounts and federation rules.

**Tomas:** The buttons won't line up. For API keys, `client.beta.organization.api_keys` lists `list` and `update` only. No `create` is listed there or in `ant beta:organization:api-keys list|update`, so drop the new button for `/v1/organizations/api_keys`.

**Ines:** Edit works for keys, then. What about the others?

**Tomas:** `update` is listed for four resources: organization members (`users`), workspaces, workspace members and API keys. Service accounts, federation issuers and federation rules list `create`, `list` and `archive`.

**Ines:** I'll call `federation_rules` on the organization accessor, as the URL suggests.

**Tomas:** The URL misleads you. REST keeps the workload identity federation paths flat, as `/v1/organizations/federation_issuers` and `/v1/organizations/federation_rules`. Python groups them as `client.beta.organization.federation.issuers` and `client.beta.organization.federation.rules`.

**Ines:** Does our Admin API key reach all of this?

**Tomas:** It doesn't. Both federation resources are OAuth-only, and so is `/v1/organizations/service_accounts`, which is `client.beta.organization.service_accounts` in Python. They reject API keys and require an `org:admin` OAuth bearer token, which the client reads from `ANTHROPIC_AUTH_TOKEN`.

**Ines:** I'll export the token next to the key.

**Tomas:** Unset `ANTHROPIC_API_KEY` first. With both variables set, the SDK uses the API key, and those three resources will refuse it.